# Choosing what to send to the Claude Platform OAuth revocation endpoint

In Claude Platform OAuth (beta), a connection is the approved link that lets your app bill a customer's Claude organization. To end one, post to `https://auth.claude.com/v1/oauth/revoke` with your client authentication parameters (`client_id`, `client_assertion_type`, `client_assertion`) and exactly one target.

| Your situation | Parameter | Result |
| --- | --- | --- |
| You want to end one known connection | `connection_id`, an `ocon_` ID | That connection ends |
| You want to end everything on a customer's user profile | `user_profile_id`, a `uprof_` ID | All of your app's connections on that profile end |
| You hold an access or refresh token | `token` | The token's connection and all of its tokens end |

Adding `token_type_hint` changes nothing, since `auth.claude.com` accepts it and ignores it.

**When to avoid `token`.** If the connection was approved under the deprecated `org:billing_attribution` scope, submitting its access token kills that single token and leaves the connection in place. Choose `connection_id` or `user_profile_id` for those connections.

**Reading the reply.** The status is HTTP 200, and the body names the connections that ended:

```json
{
  "revoked_connection_ids": ["ocon_01HV9Z"]
}
```

An empty array has several possible causes, and the response does not distinguish them. The token or ID may be unknown or owned by another app, the connection may have ended earlier, or a token may have ended while no connection did. A 200 status alone therefore does not confirm that this request ended a connection.

**What follows.** Once the connection is over, requests that bill that customer are refused by the Claude API with `user_profile_billing_not_authorized`, and its tokens stop working. An access token from a connection approved with the deprecated scope might remain usable until its expiry.